**Q: New to Colab. In the Claude Cookbook's March 2024 Claude and MongoDB RAG notebook, do I paste my keys straight into the cells?**

No. The Python notebook reads them from Google Colab secrets through `userdata.get(...)`, imported from `google.colab`. These three names are used for the data, embedding and database steps: `HF_TOKEN` holds your Hugging Face access token, `VOYAGE_API_KEY` holds your VoyageAI key, and `MONGO_URI` holds your MongoDB cluster's URI.

The Hugging Face token is used first, to download the dataset:

```python
from google.colab import userdata

hf_token = userdata.get("HF_TOKEN")
combined_df = download_and_combine_parquet_files(parquet_files, hf_token)
```

Here `download_and_combine_parquet_files` is the notebook's own helper. It fetches each URL in the `parquet_files` list and concatenates the results into one pandas DataFrame.